The `fallback_credit_token` request parameter determines how a retry after a Claude refusal is priced. With the refusal's token in it, fallback credit (beta, header `fallback-credit-2026-07-01`) bills the retry on another model at cache read prices, which differ from model to model. Without the token, the credit is forfeited and the request goes through at the normal price. In the Python SDK:

```python
client.beta.messages.create(
    model="claude-opus-4-8",
    max_tokens=1024,
    cache_control={"type": "ephemeral"},
    messages=messages,
    fallback_credit_token=token,
    betas=["fallback-credit-2026-07-01"],
)
```